**Agent Proxy and the PagerDuty credential**

The Agent Proxy is the component that supplies the PagerDuty credential when Claude uses the PagerDuty connector in Claude Tag. It injects the API key at the network boundary, which lies outside the sandbox. The key in question is the one an admin entered as **Claude's API key** on the PagerDuty connect form, typically a general-access read-only key.